A subtitle-translation tool runs on Claude Opus 4.5. It sets a temperature, caps thinking with a token budget, and writes the first words of the assistant's reply itself to steer the format. The developer is estimating a move to Claude Opus 5.6.

Per token, Claude Opus 5.6 is cheaper than Claude Opus 4.6, 4.5 and 4.1. The same text can take more tokens, though, so old token counts may understate usage.

Coming from any of those models, thinking is always on, and Claude Opus 5.6 rejects thinking budgets and sampling parameters. The tool should drop the budget and omit `temperature`, `top_p` and `top_k`.

Its pre-written opening is called prefill. Code from Claude Opus 4.5 or 4.1 must also remove that, because Claude Opus 5.6 rejects it: `messages` can't end with a prefilled assistant turn.